Lena, a designer at a small studio, made a color scheme for Claude Code that her teammates like. She has been sending the file around for each person to drop into `~/.claude/themes/` by hand.

A Claude Code plugin can carry the theme instead. She saves it as `themes/<slug>.json` in the plugin, using the same custom theme file format that users write in `~/.claude/themes/`. It then shows up in the `/theme` picker under the file's `name`, next to each user's own themes.

The manifest, `.claude-plugin/plugin.json`, has a related key, `experimental.themes`. Setting it replaces the scan of the `themes/` folder, so Lena should leave the key unset if she wants Claude Code to pick up the files from that folder. After adding the file, she runs `/reload-plugins` or starts a new session.